Before a request from a self-hosted Claude Code session goes on to the host it targets, a component in your network can check it with Anthropic and pass it along if it is allowed. The same component handles runners' requests and sends API calls on to Anthropic, while an optional orchestrator that launches runners does its polling of Anthropic directly. The component is the self-hosted Agent Proxy (public beta, needs Claude Tag), used in self-hosted environments, which are in public beta on Team and Enterprise plans and off by default.